**Teammates in Claude Code agent teams: direct messaging**

Each teammate is a full, independent Claude Code session that accepts messages from you directly. How you reach it depends on the display mode. In split-pane mode, where every teammate has its own pane, switch to that pane. In in-process mode, where teammates run inside your main terminal, select one with the up and down arrow keys in the agent panel, press Enter to view its session, and type. In-process mode also uses `x` to stop the selected teammate and Ctrl+T to toggle the task list. Agent teams are experimental and are enabled with `CLAUDE_CODE_EXPERIMENTAL_AGENT_TEAMS=1`.